Taktile's connector for Claude, which brings a Taktile decision workspace into Claude, places playground, credential and model tools under its `agents__` prefix. The agent playground has two tools, credentials have two, and models have one:

```
agents__invoke_agent_playground
agents__read_playground_session
agents__list_credentials
agents__test_credential
agents__list_models
```

These five appear on the connector's Claude marketplace listing together with the tools that create and update Taktile Agents.